A newly hired QA engineer, Wen, needs Claude Code to reach her team's staging server during test runs. Bash sandboxing is on, which limits the hosts (websites or servers) that Claude's shell commands can reach. She added the server to the `sandbox.network.allowedDomains` list, the request still failed, and she has since been editing her settings files in search of a spelling that works.

The next step after such a failure is to ask Claude why the sandbox network proxy refused the host. In Wen's case the reason is `only managed settings can add it`.

More edits to her own files aren't the fix. Managed settings are edited by an admin, and an admin needs to add the host there. Wen should send her admin the staging server's host name and ask for it to be added to managed settings.